**Q: Am I right that an old NCR carrying the same part number doesn't automatically count as a repeat in ncr-writeup?**

Right. The ncr-writeup skill in Anthropic's Claude for Manufacturing plugin checks a prior nonconformance report's (NCR's) part label before counting it as same-part history. The prior NCR does not count if the consolidated dataset's `ncrs` tab flags it `ncr_part_differs` or `ncr_dated_before_wo`, or if the ERP holds a different part for the work order that the NCR cites. In those cases Claude is told to list the prior NCR as unreliable, show both parts, and say what it would take to settle the question.